A front-end developer using Claude Code in fullscreen mode clicks a link in Claude's answer and nothing opens. A teammate on Linux reports the same thing, and they both suspect links are broken.

They need a modifier key. Claude Code 2.1.181 (June 17, 2026) changed how URLs open in fullscreen mode: it began requiring Cmd+click on macOS, or Ctrl+click otherwise. The stated reason was to match native terminal behavior.

So on version 2.1.181 or later, the developer on a Mac holds Cmd while clicking the URL, and her teammate holds Ctrl. A plain click without the modifier no longer opens the link in fullscreen mode. The change was reported for fullscreen mode specifically.